**Q: If I ask Claude for a custom interactive visualization on Databricks, the plugin's apps skill is the one meant for that, correct?**

Correct. In the Databricks plugin for Claude, the `databricks-apps` skill is for building apps on the Databricks Apps platform, and its description says to use it when asked to create data apps, analytics tools or custom interactive visualizations. The wording of the request matters, though. According to the same description, a plain "create a dashboard" request means a managed AI/BI (Lakeview) dashboard. Creating those dashboards is the purpose of a different skill in the plugin, `databricks-aibi-dashboards`.